Adversarial verification, as Anthropic's guide "Using LLMs to secure source code" (May 27, 2026) describes it, means prompting the verification agent to disprove what the discovery agent found. The verifier should assume every finding is a false positive and search for reasons it is wrong. The prompt should also include clear criteria for deciding that a finding is a true positive. According to the guide, this matters most when the discovery output contains no proof of concept. The aim is to exclude as many non-exploitable findings as possible so manual review takes less effort.